**Looking up a subscription versus looking up a trial in the Zoom Commerce API**

Zoom's Commerce API keeps trials on paths of their own, apart from the `/commerce/subscriptions` paths. The comparison here follows `commerce.md`, the Commerce endpoint inventory in the rest-api skill of the partner-built Zoom plugin in anthropics/knowledge-work-plugins.

| | Subscription lookup | Trial lookup |
|---|---|---|
| Method and path | `GET /commerce/subscriptions/{subscriptionNumber}` | `GET /commerce/trials/{trialReferenceId}` |
| Operation ID | `getSubscriptionDetails` | `getTrialDetails` |
| Path parameter | `subscriptionNumber` | `trialReferenceId` |
| Looked up by | the subscription number | the end customer's Zoom account number or the trial ID |

The main difference lies in the identifier. `getSubscriptionDetails` gets subscription details for a given subscription number, and that number is the one key its summary names. `getTrialDetails` is described with two ways in: it gets trial details for an end customer either by that customer's Zoom account number or by the ID of the trial. A partner who knows the customer's Zoom account number but has no trial ID at hand therefore still has a listed way to fetch the trial details.

Listing follows the same division. To get the trial subscriptions for a Zoom partner, the request is `GET /commerce/trials`, operation ID `getAllTrialSubscriptions`. Paid subscriptions are listed by a separate endpoint, `GET /commerce/subscriptions`.

All of these paths are appended to the base URL `https://api.zoom.us/v2`, so the trial lookup in full is written like this.

```
GET https://api.zoom.us/v2/commerce/trials/{trialReferenceId}
```